The `fallbacks` parameter turns on server-side refusal fallbacks in the Claude API. It is a beta feature, sent on the beta messages call together with the beta header `server-side-fallback-2026-07-01`. Fallbacks are opt-in, and a refused request that lacks them simply stops. New code for Claude Fable 5.2 (`claude-fable-5-2`) should include `fallbacks` by default. The Claude Java SDK sets it on the beta `MessageCreateParams.builder()`.

```java
.fallbacksDefault()
.addBeta(AnthropicBeta.SERVER_SIDE_FALLBACK_2026_07_01)
```